A workshop organizer at a municipal water utility is emailing attendees a preparation checklist. The group, some writing Python and some C#, will build an agent in which Claude keeps working while a slow job runs in the background.

Anthropic's async tool loop tutorial suits the session. It builds a loop on the Claude Messages API for async tools and takes about 15 minutes. The checklist has three items:

- Install the latest version of the SDK.
- Have a credential that the SDK can find. On their own computers, attendees get one by signing in with the CLI. Anthropic's Authentication page lists other credentials.
- For the C# program, use .NET 9 or later. This requirement applies to C# only.

The organizer also asks everyone to read the async tools page beforehand. It explains running results, wait calls and late results, and it lists the models that support async tools.